Eighteen of the twenty requirements in Amara's spec for a fleet-tracking dashboard are marked essential. Each came from someone who insisted the launch depends on it, and the release now looks months away.

Anthropic's product-management plugin has advice for this in its write-spec skill, which drafts product requirements documents. P0 is its label for Must-Have requirements, the ones a feature cannot ship without. The skill advises being ruthless about them, because "the tighter the must-have list, the faster you ship and learn." It states the risk directly: "If everything is P0, nothing is P0."

The method is to challenge every must-have with one question: "Would we really not ship without this?" Amara can put it to each of her eighteen items. Those the team would in fact ship without come off the P0 list.